Getting into office hours meant registering ahead of time, whereas seeing a demo only meant dropping by between sessions. Both were available all day, running beside a program divided among the Founder stage, the Builder stage and workshops. That was the structure of the agenda at Code w/ Claude 2026 Tokyo that included the workshop "Tool, skill, or subagent? Decomposing an agent that outgrew its prompt."